Marisol runs logistics for a retailer whose Slack setup is an Enterprise Grid, one Slack organization containing several workspaces. From her team's channel she asks Claude to post the weekly shipping summary in #all-regions, a channel that both the US and EU workspaces can see. Claude declines right there in her team's channel.

Claude Tag, the feature that lets people work with Claude in Slack, refuses when a request needs it to act in a channel shared across more than one workspace in the Grid. The refusal appears in whichever conversation the request was made. Claude words it itself, so the text varies, but it may give the reason "Claude isn't available in channels shared across your Enterprise Grid".

Marisol can point the request at a channel that belongs to a single workspace, or move the conversation to such a channel.